**`requestState` in MCP SEP-2322: purpose and use cases**

`requestState` is a field defined by the Model Context Protocol proposal SEP-2322, "Multi Round-Trip Requests" (created 2026-02-03, status Final). A server places it in an incomplete response and the client echoes it back on the retry, so one logical request can span several round trips while the server stores nothing on its side. The proposal gives two main use cases: rolling upgrades of horizontally scaled server instances, and load shedding from an overloaded instance. As a Final SEP it is a historical record of the accepted design, and the current MCP specification holds the authoritative requirements.